**If `maxEffortLevel` is set in both my settings and my company's managed settings, which cap does Claude Code use?**

It uses the lowest one. Managed settings, which an organization deploys, usually override user, project, and local files as well as the `--settings` flag, but `maxEffortLevel` is an exception on Claude Code v2.1.267 or later. A lower cap from any scope is honored, `--settings` included, even when the managed settings that Claude Code applies specify a higher cap.

In practice you can bring the cap below your organization's value from `~/.claude/settings.json`, a project file, or the command line. Setting a higher cap yourself won't raise it, because the lowest cap is the one that applies.